A newsroom's tools developer maintains a spreadsheet of who belongs to each desk's team in Claude Enterprise. Editors update it by hand, and it drifts out of date.

The roster can come from the Admin API instead. `GET /v1/organizations/rbac_groups/{rbac_group_id}/members` lists a group's members, oldest first, for an Enterprise Admin API key with the `read:rbac_groups` scope. The Python SDK exposes it in the beta namespace:

```python
client = anthropic.Anthropic()

for member in client.beta.organization.rbac_groups.members.list(
    "rbac_group_01UvWxYzAbCdEfGhIjKlMn", limit=100
):
    print(f"{member.user_id}: {member.email}")
```

Every entry has `type: "rbac_group_member"`, plus `rbac_group_id`, `user_id`, `email` and `created_at`. The email gives editors a readable column, while `user_id` is the value that the add-member and remove-member endpoints take. Because the order is oldest first, the newest entries come at the end of the list.